**Our product docs live on `example.com`, with more under `docs.` and `status.`. What goes in the environment's host list?**

For a `limited` environment in Claude Managed Agents (beta), list exact hosts unless the agent needs the site and all its subdomains. When it does, `allowed_hosts` needs two entries, shown here as the Python config value:

```python
"networking": {
    "type": "limited",
    "allowed_hosts": ["example.com", "*.example.com"],
}
```

Listing the wildcard alone fails quietly. If a web tool's `allowed_domains` names `example.com` and `allowed_hosts` has only `*.example.com`, the check at session creation counts the domain as covered and creates the session, yet the tool returns nothing from `example.com` itself. With just three known hosts, naming each one is the better choice.